**Where in the Claude Console do I add a key that belongs to just one of my EFS customers? And what if I don't see an option for that?**

Go to the Data retention page (`https://platform.claude.com/data-controls/retention`), find **Encryption keys**, and follow **Add key**. In the dialog box, select **Use this key exclusively for one of your customers**. That is the Console route for registering a customer-held key under Enterprise Frontier Safeguards (EFS) on Claude Platform, and this setup requires the Organization Admin role.

Should the checkbox be missing, close the dialog box and add the key with the Admin API instead. During the beta, check with your Anthropic account team before registering a customer's key by either route.